A developer comparing workflows with agents for a Claude application can turn to a Claude Academy lesson titled Workflows vs agents. Before it come lessons on three kinds of workflow, namely parallelization, chaining and routing, along with one on agents and tools and another on environment inspection. They are collected in the course "Claude with Google Cloud's Vertex AI" under the section heading "Agents and workflows".